A missing `inventory` tab in the plant's consolidated workbook does not mean that no suspect parts are on hand. The quantities have to be obtained another way: by asking about each location in turn, or by reading the ERP or an inventory export. Whatever comes back is recorded as unverified until confirmed. Anthropic's Claude for Manufacturing plugin gives Claude this instruction in `ncr-writeup`, the skill that writes a nonconformance report (NCR) and locates the affected parts for containment.